**Durable records for an async tools client**

A durable call record lets a client prepare for losing the event stream of a Claude Managed Agents (beta) session with async tools. The client writes each call's ID before starting the call, and writes the result before sending it, using storage that outlives the client itself. The record is needed because a stream can drop, and the server can also end it without an error after several minutes with no event. The client then reconnects to the session.